Someone who wants to build automations and AI Agents on Make while working in Claude can find a plugin for that purpose in the Claude marketplace on claude.com. Installation starts from a button on the listing labelled "Add to Claude". The entry is named simply Make, and its tagline reads "Build Make automations and AI Agents from Claude".